Claude for Word, the add-in that brings Claude into Microsoft Word, is not recommended for four uses. Final client deliverables or counterparty sends should not go out without human review. Litigation filings or audit-critical documents should not be produced without verification. The add-in should not replace legal or financial judgment. Documents containing highly sensitive or privileged data should not be used with it without proper controls.